A communications intern has been handed a stack of reports to proof for visual slips and wants to know what usually goes wrong. The applying-brand-guidelines skill in Anthropic's claude-cookbooks repository offers a list in its sample `REFERENCE.md`, written for the made-up Acme Corporation, which names seven common mistakes. The first is using a generic blue instead of Acme Blue #0066CC. Next come stretching the logo instead of maintaining its aspect ratio, using too many colors rather than sticking to the approved palette, mixing font families and leaving the logo off the first page. The sixth is a date format other than "Month DD, YYYY". The seventh is inconsistent decimal places, where currency takes 2 and percentages take 1. Against that list, a report dated 2025-01-15 in its body text, or showing percentages with two decimals, gets flagged.